A document that exists only as a file has not been seen or checked, since the person reads the reply. So each document must appear complete in Claude's reply, with a Word or Excel copy allowed as an extra and `.txt` ruled out. An approver's name comes from asking rather than from the account, memory blocks go wherever the plant keeps its memory, and records passed to another skill are saved and given as a summary instead of raw YAML. These output rules govern `customer-inquiry-intake` in the Claude for Manufacturing plugin.